**One path, two jobs**

A contractor named Luis is setting up a Claude organization for a client. He wants to add a new identity issuer and then check the full set of issuers the organization has. He assumes he needs two different URLs.

In the Claude platform's beta organization API, both operations use the same path, and the HTTP method decides which one runs:

```
POST /v1/organizations/federation_issuers
GET  /v1/organizations/federation_issuers
```

The **POST** request is Create Federation Issuer, and the **GET** request is List Federation Issuers. Neither path includes an issuer ID. Luis sends the POST to add the issuer and the GET to view the list.

For both calls he needs an OAuth access token with the `org:admin` scope, from `ant auth login --scope org:admin` or a workload identity federation rule. Admin API keys are not accepted.